# Troubleshooting: MCP tools and prompts that look wrong in Claude Code

These entries cover Model Context Protocol (MCP) servers connected to Claude Code. A server can supply tools, which Claude calls, and prompts, which you run as commands.

## `/context` shows `(deferred)` or `(loaded on-demand)` below the `auto` threshold

**Setting:** `ENABLE_TOOL_SEARCH=auto`. In this threshold mode, tools that would otherwise be deferred load upfront while their definitions total under 10% of the context window. At 10% or more, tool search turns on and tools are discovered on demand.

**Cause:** Tool search was already on in this conversation and stayed on. The total can fall afterward, for instance while MCP servers reconnect in a resumed session.

**Fix:** None is needed. Claude loads each of those tools when a task calls for it. Tool search runs on Claude Opus 4, Claude Sonnet 4, Claude Haiku 4.5 and later models, or Opus 4.5, Sonnet 4.5, Haiku 4.5 and later on Google Cloud's Agent Platform.

## A server's tools work, but none of its prompts are listed

**Cause:** Check whether the server is named `anthropic-skills`. Claude Code reserves that name for skills synced from claude.ai, so prompts from a server with that name are not shown. Its tools are unaffected.

**Fix:** Give the server a different name in your MCP configuration.

## You are unsure how to type a prompt's command

**Background:** The command list shows an MCP prompt as `/servername:promptname (MCP)`. The same prompt also runs as `/mcp__servername__promptname`.

**Fix:** When you use the `/mcp__` form, check the server name character by character. ASCII letters, digits, underscores and hyphens stay as they are, and every other character becomes `_`. A name such as `ops.tools` is typed as `ops_tools`.